Some Claude Code jobs are long, involve many turns and need repeated verification. Others produce results that the developer has no quick way to verify, so the model should check its own work more as it goes. Both cases call for going above the default, one step per rerun, with the climb ending as soon as the expected work gets completed. The control to turn up is the effort level, which tells the model how many resources to spend.